A spreadsheet at an online-course company multiplies token counts by two numbers: $2 per million input tokens and $10 per million output tokens, the base prices of Claude Sonnet 5.6 (`claude-sonnet-5-6`). The developer uses it to forecast the cost of generating quiz questions from thousands of lessons. Finance asks whether those two figures tell the whole story.

They are only the base token rates. Complete Claude pricing is published at platform.claude.com/docs/en/about-claude/pricing, and it includes batch discounts and prompt caching rates as well. Prices there are the ones to consult before the forecast is signed off.

The developer opens the pricing page, finds the batch discount and the prompt caching rates, and adds rows for them to the spreadsheet. One caution applies to caching: the price of a cache read differs by model, so the row must use the rate for Claude Sonnet 5.6 and be updated if the model changes.